**What exactly does Anthropic's Alice Fong ask Claude to check in a board deck?**

She makes two requests, according to her May 2026 article. After handing the quarterly board deck file to Claude Cowork, Fong, who is on Anthropic's corporate finance and strategy team, asks it to validate that every number and claim reconciles to a single source of truth. Her second request is that it read the narrative the way a board member would, flagging places where the story contradicts itself or assumes context the reader doesn't have. Fong says Claude catches things she would otherwise miss, and that it does so "every time the numbers move, not just once."